**Q: I'm designing a database table to mirror our Claude Enterprise connectors. Which fields come back for each one?**

Each object in the `data` array of a List Connectors response (`GET /v1/organizations/connectors` on the Claude API) has 13 fields: `id`, `created_at`, `created_by`, `directory_connector`, `enabled`, `installation_source`, `managed_auth`, `name`, `tool_policies`, `type`, `updated_at`, `updated_by` and `url`.

`type` is always `connector`, and `id` carries the `mcpsrv_` prefix. Allow nulls for `created_by`, `directory_connector`, `name`, `updated_by` and `url`. `enabled` and `managed_auth` are booleans, `installation_source` is `custom` or `directory`, and `tool_policies` is an array. The two timestamps are RFC 3339 datetime strings.

The Connectors API is in beta, requires the header `anthropic-beta: ce-connectors-2026-09-16`, and is available only to Claude Enterprise organizations without HIPAA readiness enabled.